**A message that calls for an administrator**

Clearing cookies, switching browsers and asking for a password reset took up twenty minutes of Tomás's afternoon. He builds features for a gym-membership app, and the web page of the team's agent server keeps saying that logging in isn't set up on this server.

The page is the console of a self-hosted Claude Managed Agents server, and the message means that an administrator needs to set up sign-in. Tomás should pass it on to whoever administers the server.

The administrator does the setup once. It consists of setting up single sign-on including the terminal login, serving the console over HTTPS, and adding the console's address to the identity provider application. Afterward, Tomás opens the console, clicks **Continue with SSO**, and signs in through the identity provider.